Crop-rotation plans for oddly shaped farms sometimes never pass every item on an agronomy app's checklist. In those runs the agent speaks once more after the last verdict, and the developer's code hangs, waiting for another verdict on that extra turn.

No such verdict is coming. The app uses outcomes in Claude Managed Agents (beta, header `managed-agents-2026-04-01`), where a grader evaluates the work against a rubric for a limited number of iterations. The optional `max_iterations` field of `user.define_outcome` sets the limit, with a default of 3 and a maximum of 20.

When `span.outcome_evaluation_end` reports the `result` value `max_iterations_reached`, no further evaluation runs. One final acknowledgment turn follows, and then the session transitions to `idle`. The code should stop expecting evaluation events at that result and wait for `idle` before treating the session as finished.